A citation checker for academic editors began life on the computer use tool and is moving to web-only work on `claude-opus-5-6`. Its old code answers every action with a sentence and an image, including actions that open or close tabs.

The browser use tool (`browser_toolset_20260801`) on the Claude API keeps the computer use tool's batch contract, including one `tool_result` per `tool_use` in the next `user` message, with two exceptions. The first is the halt text sent for calls skipped after a failure, which here is `Not executed: an earlier action in this turn failed.`

The second is what a successful result holds. For `new_tab`, `switch_tab`, `close_tab` and `list_tabs`, the content must be exactly one `browser_state` block, which reports tab state, with no text or image beside it. Any other member, such as `left_click` or `key`, returns its text or image and may add a `browser_state` block.